**Certifying Claude Data queries as trusted**

Marking Claude Data queries as trusted takes two things: the admin setting "Certified queries" (found under "Data", and covering artifacts too) and a plugin, picked by an admin, that stores the queries. Disabling the setting does not cut off Claude's access to what is stored, because those queries stay readable in every place the plugin is installed. In the Compliance API's Get effective organization settings response, the setting is the boolean `claude_data_certified_queries_enabled`.